Before asking Claude to analyze her survey data, Hana, a freelance market researcher on the Pro plan, wonders whether she has to switch something on first. She also wonders what happens if the analysis needs a software library that isn't already installed.

For individual plans, both questions have simple answers. Code execution and file creation, the feature through which Claude runs code and builds files in a conversation, is enabled by default on the Free, Pro, Max and Ultra plans. Network access is enabled on those plans as well, which allows Claude to install packages from approved sources. Hana can upload her data and ask for the analysis straight away. These defaults apply to the four individual plans; Team and Enterprise organizations have their own defaults, which their owners control.